Lena, a junior developer, wants machine feedback on her first large change before her teammates look at it. Her workaround has been to mark the pull request ready, wait for Claude's comments, and switch it back to draft.

There is a direct route. Code Review, the managed service in which Claude reviews GitHub pull requests, skips drafts in automatic reviews, but a comment command runs on a draft. Lena can leave the pull request as a draft and post this as a new top-level comment:

```text
@claude review
```

It starts a single review before she marks the pull request ready. She needs write, maintain, or admin permission on the repository, and editing an earlier comment doesn't count. If she uses `@claude review always` instead, the subscription to reviews on push begins only once the pull request is marked ready.